**`src/activity.ts` in the Chat SDK × Claude Managed Agents quickstart**

`src/activity.ts` performs in-process fan-out of turn activity to live subscribers. It belongs to the quickstart at `managed-agents/chat-sdk` in the anthropics/claude-quickstarts repository, which puts a research analyst in a browser chat window using Vercel's Chat SDK. Fan-out means that activity from a turn is delivered to each subscriber currently listening, and in-process means this happens inside the server process. The app's chat page includes a live feed showing the tool calls the analyst makes.